Tom runs a one-lawyer family practice with no IT department and worries that a strict setup will block every skill he tries. The `legal-builder-hub` plugin (anthropics/claude-for-legal) controls this through `mode:` in `allowlist.yaml`. The template default is `restrictive`, which is fail-closed: it refuses unknown sources until they are added. The alternative, `permissive`, flags unknown sources and asks before installing.

The `cold-start-interview` skill offers `permissive` to solo and small firms because they lack IT-curated publisher lists, so restrictive mode would refuse everything. It keeps `restrictive` for midsize and large firms, in-house teams and government, whose security policies want a firm gate. Tom would be offered permissive, but it is not set automatically. The skill tells Claude always to confirm the mode with the user and never to write permissive without explicit user consent.